List Dreams, a beta endpoint, is reached on Claude Platform on AWS at a regional `aws-external-anthropic` host. The curl example signs the request with `--aws-sigv4` and the AWS access key pair, and adds the session token, workspace ID, version and beta headers.

```bash
curl https://aws-external-anthropic.$AWS_REGION.api.aws/v1/dreams \
    -H 'anthropic-version: 2026-10-21' \
    -H 'anthropic-beta: dreaming-2026-04-21' \
    --aws-sigv4 "aws:amz:$AWS_REGION:aws-external-anthropic" \
    --user "$AWS_ACCESS_KEY_ID:$AWS_SECRET_ACCESS_KEY" \
    -H "x-amz-security-token: $AWS_SESSION_TOKEN" \
    -H "anthropic-workspace-id: $ANTHROPIC_AWS_WORKSPACE_ID"
```